**Q: We call Claude through Amazon Bedrock, so the preserved-thinking check is only a first-party API thing we can ignore, isn't it?**

You can't ignore it. Amazon Bedrock, Claude Platform on AWS, Google Cloud and Microsoft Foundry all run the check, which compares each thinking block with the conversation that produced it on models such as Claude Fable 5.2. Platforms that offer the related betas use the same beta names, and each beta's own page lists its platforms, so confirm availability before assuming the controls exist on yours.

On every platform, the response is the only place the result is visible. Whether the diagnosis header, which names the cause of the first failing block, is forwarded on a 200 is up to the platform, so don't rely on receiving it.